**Q: We're building an MCP host and want one tidy skill list. Is it fine to merge server skills with local ones so the model can't tell them apart?**

That breaks a requirement of SEP-2640, the MCP Skills Extension (created 2026-04-23, Final). When skill content from an MCP server enters the model's context, the host MUST tag it with the identity of the server it came from, and it MUST NOT make that skill look the same as one loaded from the local filesystem. The reasoning is that the model, rather than the host, decides whether to follow a skill's instructions. MCP-served skills count as untrusted input, and if the model cannot see where a skill originated, that rule cannot be enforced at the layer that actually acts on the text.